**Incident write-up: an agent prototype that mishandled Claude's replies**

*Setup.* A prototype agent built on the OpenAI Python SDK was redirected to `claude-sonnet-5-6` using the Claude API's OpenAI SDK compatibility layer, which lets OpenAI client code call Claude for testing and comparison. Model choice was never an obstacle: the layer is offered on all Claude models, via the Messages API on the Claude API. Three assumptions in the handler were wrong.

*Assumption 1: several candidates per call.* The agent ranked candidates and fell back to `choices[1]`. That element does not exist, because `choices[]` always has a length of 1.

*Assumption 2: refusals and audio have their own fields.* Branches on `choices[].message.refusal` and `choices[].message.audio` never ran. The layer leaves both empty in every response.

*Assumption 3: error wording matches OpenAI's.* Retry logic searched for phrases copied from OpenAI error messages and matched nothing. The error format is consistent with the OpenAI API, yet the detailed messages differ, and their only proper uses are logging and debugging.

*Fix.* The handler now reads the single choice and touches only fully supported fields: `index`, `finish_reason`, `message.role`, `message.content` and `message.tool_calls`.

```python
def summarize(response):
    choice = response.choices[0]
    return {
        "index": choice.index,
        "finish_reason": choice.finish_reason,
        "role": choice.message.role,
        "content": choice.message.content,
        "tool_calls": choice.message.tool_calls,
    }
```

Here `response` is the value returned by `client.chat.completions.create`. Error text now goes to the log, and no branch inspects it.

*Follow-up.* Since the layer is not considered production-ready for most use cases, the shipped agent will call the native Claude API.